**We run several Claude models. Which groupings do I need so that the per-token rates I compute from the analytics reports mean something?**

With the Usage and Cost Analytics API, group both the cost read and the usage read by `model` and `service_tier`. Apply the grouping to both so that the amounts and token counts match up:

```
GET /v1/organizations/analytics/cost?group_by[]=model&group_by[]=service_tier&group_by[]=token_type
GET /v1/organizations/analytics/usage?group_by[]=model&group_by[]=service_tier
```

These lines show only the grouping parameters; add the same date range to each. Where prices differ by `context_window`, `speed` or `inference_geo`, add those dimensions to both reads as well. The cost read carries one extra grouping, `token_type`, whose values name the usage fields to divide by. After that, drop the `priority` tier rows and divide the cents by the tokens.